**When is it a mistake to pull a big reference document out of a Claude prompt?**

*I maintain a product catalog that's pasted into each request. I keep hearing I should make the model look it up instead.*

Moving a large reference document behind a tool or a skill does cut Claude API cost, since the full text stops riding along in every prompt. Two situations argue against it. One is when each call needs most of the document rather than a single section. The other is when your eval shows misses on cases that hinge on rules the model now has to go looking for. If a typical request touches one section of the catalog, try the move, re-run the eval, and revert if those misses appear.